While tidying up access, Tomás finds that the service account used for Claude's Google Cloud calls inherits a view-only role from the organization. He is inclined to skip it, since it can't change anything.

The account belongs to Claude Code's self-hosted Agent Proxy, which adds tokens created as that identity to sessions' requests. The identity must not hold the rights ruled out for protecting the proxy's VM and its disk, such as reading disks. A read-only label doesn't settle the question, because some read-only roles include read access to disks.

Tomás checks roles at each level, starting from each VM's disk and service account and working up to the organization. He includes the read-only roles in that review and removes any grant that lets the proxy's identity read disks.